**I keep hearing I should limit "what sessions can do" in an Agent Proxy deployment. Which accounts does that actually mean, and what's the goal?**

In a setup with Claude Code's self-hosted Agent Proxy (public beta), limit the rights of every identity a session can use. That group includes the runners' identity, the proxy's cloud identity, and credentials kept in Claude Tag bundles or in the secrets file.

The goal is one test you can apply to each: the identity must give sessions no route to the machines, disks, snapshots, VM images, or secrets of the proxy, other runners, or the orchestrator. Check it in the cloud projects or accounts, Kubernetes clusters, and secret managers involved, and in any right to assume identities or grant permissions.